A script at a ticketing marketplace downloads Okta's public keys into a file, on the theory that Anthropic will need them uploaded before the event-blurb generator can call Claude. The script is unnecessary.

In Workload Identity Federation (WIF), which exchanges an Okta JWT for a short-lived Claude API access token, Okta is registered with Anthropic as a federation issuer. The issuer uses the Okta custom authorization server's URL and discovery mode:

```json
{
  "name": "okta-prod",
  "issuer_url": "https://acme.okta.com/oauth2/aus1a2b3c4d5e6f7g8h9",
  "jwks": { "type": "discovery" }
}
```

With `"type": "discovery"`, Anthropic reads Okta's `.well-known/openid-configuration` discovery document, finds the `jwks_uri` it advertises, and fetches the JWKS (the set of signing keys) from there. The URL must belong to a custom authorization server, including `default`, since Okta publishes no signing keys for org authorization server tokens. These values work in the Claude Console wizard or the Admin API.